**Our internal wiki says Claude's memory tool only works with a beta header. Still true? I'm on Python.**

No beta header is required for the memory tool. The ordinary Messages call in the Python SDK accepts it:

```python
import anthropic

client = anthropic.Anthropic()

message = client.messages.create(
    model="claude-opus-5-6",
    max_tokens=2048,
    messages=[{"role": "user", "content": "Draft a reply to this support ticket."}],
    tools=[{"type": "memory_20250818", "name": "memory"}],
)
```

The confusion may come from where the convenience code lives. The SDK's memory helpers, such as `BetaAbstractMemoryTool`, and the tool runner at `client.beta.messages.tool_runner` sit in the beta namespace. That placement applies to those SDK surfaces, while the tool itself can be declared in a plain request like this one.